**Decision guide: writing test cases by hand or generating them with Claude**

An evaluation dataset is a collection of input examples, called test cases. During a prompt evaluation, each test case is combined with the prompt under test and sent to Claude, which shows how well the prompt performs across different scenarios. Three decisions shape the dataset, and the Claude Academy course "Claude with Amazon Bedrock" gives guidance on each.

**Who writes the test cases?** There are two ways to create them:

| Approach | What you do |
|---|---|
| Manual | Write each test case by hand |
| Automatic | Have Claude generate the test cases |

Either way, the result plays the same role: a set of inputs to feed into the prompt. The course takes the automatic route for its AWS coding prompt.

**Which model should generate them?** If you choose automatic generation, a faster model like Haiku makes sense. The reason is volume: the job produces multiple test cases.

**How many test cases do you need?** That depends on the stage of the work.

- For initial development, three test cases are enough. The course generates three.
- For production evaluation, three are too few. It needs significantly more examples, and it needs greater variety among them.

Count and variety are both part of the production requirement. A developer preparing a production evaluation of an AWS coding prompt would therefore add many more test cases and also widen the range of tasks they cover.